Sponsorship is a precondition for formal review of a Specification Enhancement Proposal (SEP), the design document that proposes a feature or process for the Model Context Protocol (MCP). The sponsor is either a working group or the Core Maintainer group, and most proposals start with a working group. Fit with the MCP roadmap also matters, because SEPs outside its priority areas face a longer queue and a higher bar.